On Windows, a reply that Python "was not found" and is available from the Store counts as python3 failing. That reply, like a missing python3, leads to one more attempt using `python`. If this also fails, the user is shown the command and the shell's answer, told that Python 3.7 or later must be on the PATH as python3 or python, and the run ends. The requirement exists because `/math-proof:siege` in the math-proof plugin for Claude Code depends on its ledger.py bookkeeping script.